`scvi.model.TOTALVI` is the class that creates a totalVI model for CITE-seq data. The totalVI reference in the scvi-tools skill of Anthropic's Bio-Research plugin builds it with `n_latent=20` and `latent_distribution="normal"`, offering `"ln"`, which it labels log-normal, as the alternative. It trains with early stopping and checks training by plotting `elbo_train`.

```python
model = scvi.model.TOTALVI(
    adata,
    n_latent=20,
    latent_distribution="normal"  # or "ln" for log-normal
)

model.train(
    max_epochs=200,
    early_stopping=True,
    batch_size=128
)

model.history['elbo_train'].plot()
```